**Three ways to give Claude an image through the Messages API**

A picture can reach the Claude Messages API as encoded bytes, as a web address, or as a file ID. JPEG, PNG, GIF and WebP are the four formats you can declare for encoded bytes, using the `media_type` values `image/jpeg`, `image/png`, `image/gif` and `image/webp`. Whichever route you take, it goes in the `source` of a block with `type: "image"`, and the source's own `type` is `base64`, `url` or `file`.

```json
{"type": "image", "source": {"type": "url", "url": "https://example.com/chart.png"}}
```

```json
{"type": "image", "source": {"type": "file", "file_id": "<file ID>"}}
```